Terraform is up to date, the command-line tool is installed, and a developer at a stationery wholesaler is ready to define an order-lookup agent and its sandbox as code. Her manager asks whether anything outside her laptop has to be in place first.

One thing does. The Anthropic Terraform provider (beta) needs Terraform 1.11 or later and the `ant` CLI, but Managed Agents resources carry a further requirement: the organization must have access to Claude Managed Agents. Both resources in her plan belong to that group. `anthropic_beta_agent` bundles a model, a system prompt and tools, and `anthropic_beta_environment` is the isolated cloud container where those tools run.

She should therefore confirm that the organization she is targeting has that access before applying. Its ID appears in the output of `ant auth status`.